**CAPTCHAs and other human checks**, the setting that lets users ask Claude to try a CAPTCHA, is turned on by an Owner or Primary Owner in **Organization settings > Capabilities**. A list of roles may open at that point; the owner reviews the selected roles and clicks **Turn on**. Enterprise plans add a requirement: users with custom roles also need the capability that has the same name. Organizations that have enabled HIPAA don't have this setting.